The Zoom plugin is a Claude plugin for planning, building and debugging Zoom integrations. It lives under `partner-built/zoom-plugin` in Anthropic's `knowledge-work-plugins` GitHub repository. Among its reference files is a Video SDK Linux guide on the SDK architecture pattern, which says that any Zoom Video SDK feature can be implemented with one three-step pattern: first get the singleton or helper, then implement the delegate, then subscribe and use. The guide writes the sequence in one line:

```
1. Get Singleton/Helper → 2. Implement Delegate → 3. Subscribe & Use
```